Making a private Model Context Protocol (MCP) server usable in claude.ai divides work between two parties. The infrastructure team runs several containers, from images that Anthropic publishes, inside the company network. A member with the Owner or Primary Owner role acts before and after: creating a tunnel and its tokens at **Organization settings > Tunnels** for the team to use, then adding the connector at **Organization settings > Connectors**. The containers form the tunnel stack of a Claude Enterprise MCP tunnel.